Ingrid runs IT for an architecture firm on a Claude Team plan. The partners want a pause on every add-on and custom instruction pack while they rethink their tooling, and she was about to hide each item one by one.

One switch covers the whole organization. As an Owner of a Team or Enterprise organization, she opens **Policy** in **Organization settings** and turns off the switch for plugins and skills. If **Organization settings** lists **Plugins & skills** or **Skills**, **Policy** is a tab on that page. Otherwise it is a page under **Library**. Turning the same switch back on restores plugins and skills.

She should warn staff first. Claude Desktop may remove the synced plugins and skills saved on members' computers, along with any changes members made. The items download again when the switch is back on, but the changes don't return.